**Some role calls got refused right after I ran the Console's bucket check for EFS. Did I misconfigure something?**

Not necessarily. "Test setup" is the Claude Console button you press once the Enterprise Frontier Safeguards (EFS) Terraform apply has finished, and part of its work is trying the IAM roles, with some tries meant to be refused.

The test, like the checks that follow later, also reads the bucket's configuration and writes, reads and deletes one small test object under `verify/` or `safeguards-data/verify/`. A check for transcripts writes one object under `transcripts/test-setup/` and deletes it.